**Where is cache lifetime set for Claude prompt caching? I went looking for a header or a number of seconds, something like 3600, to get one hour.**

The setting lives in the request body, inside the `cache_control` object of your Messages API call. For a 1-hour TTL (time to live, meaning how long the cache lasts), add a `ttl` key with the string `"1h"` and leave `type` as `"ephemeral"`:

```json
"cache_control": {"type": "ephemeral", "ttl": "1h"}
```

Placement follows the usual rule: the object goes on the last block of the stable prefix, the part of the prompt that repeats unchanged across requests. On a shared system prompt it reads:

```json
"system": [
  {"type": "text", "text": "<large shared prompt...>", "cache_control": {"type": "ephemeral", "ttl": "1h"}}
]
```